**A content cap that is not an exact number**

A developer building a reading assistant for graduate students set a ceiling on how much retrieved material Claude takes in. Two things in the logs look like bugs. On HTML articles, input token counts land slightly off the configured figure. On journal papers in PDF form, the ceiling seems to have no effect.

Both observations match how the Claude API's web fetch tool treats `max_content_tokens`, the parameter that truncates fetched content beyond a set length. First, the limit is approximate, so the real number of input tokens can differ from it by a small amount. Cost estimates and tests should allow for that margin instead of expecting an exact count. Second, the limit covers text content only. Binary content such as a PDF falls outside it, so the assistant cannot count on this parameter to shorten fetched papers.